**Token usage on our reporting agent is dominated by big query results that only get summed. What can the Claude API do about that?**

Move the summing into code with programmatic tool calling, which needs the code execution tool at version `code_execution_20260120` or later and a supported model such as `claude-opus-5-6`. Claude writes a script that loops over your tool inside a code execution container. Each large result set goes to the running script, which processes it before anything returns to Claude. Only the aggregated conclusion comes back to the model, for example the top region and its revenue total, so the raw rows stay out of Claude's context. That is where the token savings come from. Mark the query tool with `"allowed_callers": ["code_execution_20260120"]` and describe its output format in the tool description.